To keep one Claude Opus 5.6 request on US inference when calling Claude Platform on AWS from Python, import `AnthropicAWS` from `anthropic`, build the client, and add a single argument to the Messages API call.

```python
from anthropic import AnthropicAWS

client = AnthropicAWS()
reply = client.messages.create(
    model="claude-opus-5-6",
    max_tokens=1024,
    messages=[{"role": "user", "content": "Name three prime numbers."}],
    inference_geo="us",
)
print(reply)
```

That argument is `inference_geo="us"`. The client picks up `AWS_REGION` and `ANTHROPIC_AWS_WORKSPACE_ID` from the environment, so the constructor here takes no arguments.